Yusuf reorganized his team's Claude Code plugin over the weekend. He renamed one folder and moved some shared commands up a level, next to the plugin, so that a second project could use them.

Running `claude plugin validate <path>` flags both changes, because it checks the component paths listed in the plugin's manifest. For the renamed folder it prints:

```text
Path not found: <path>. The runtime loader will report this as a load failure.
```

That path no longer exists, so he either corrects it in the manifest or creates the directory. For the shared commands it prints:

```text
Path contains ".." which could be a path traversal attempt: <path>
```

This component path escapes the plugin directory. Yusuf needs to use paths inside the plugin root, so he moves the shared commands back into the plugin and updates the manifest.